**Q: Which identifier URI style is safe for the Claude API audience? Our automation has to work in several different Entra tenants.**

Use `api://<APP_ID>`, where `<APP_ID>` is the client ID of the app registration that represents the Claude API audience. Microsoft Entra ID accepts that format everywhere.

An `https://` URI is the wrong choice here. Entra limits `https://` identifier URIs to domains that the tenant itself has verified, so in most tenants `https://api.anthropic.com` can't be registered, even though the token is headed for Anthropic. With the registration's ID in `APP_ID`, this command sets the URI and also requests v2.0 tokens:

```bash
az ad app update --id "$APP_ID" \
  --identifier-uris "api://$APP_ID" \
  --set api.requestedAccessTokenVersion=2
```